Ahead of a product release, a quality assurance tester at a fitness video service wants to set up a test stream and remove it when she is done. Her company uses Bitmovin, and she would like to do this from Claude.

Bitmovin's listing in the Claude marketplace says its connector lets users run Stream Lab tests. The Bitmovin connector lists three Stream Lab tools, each beginning with the `streamlab_` prefix:

```
streamlab_createStream
streamlab_createStreamTarget
streamlab_deleteStream
```

As the names indicate, one creates a stream, one creates a stream target and one deletes a stream. The tester can add the connector through the "Add to Claude" link on its marketplace page, claude.com/marketplace/plugins/bitmovin-connector.